**Prompt caching on the Anthropic API and its March 2025 improvements**

An application often needs Claude to see the same material on many requests, such as a large document, a set of instructions or a group of examples. Prompt caching lets a developer store this frequently accessed context and reuse it between API calls, so the same information does not have to be sent each time. In its announcement of March 13, 2025, Anthropic said that for long prompts caching reduces costs by up to 90% and latency by up to 85%.

That announcement brought two improvements to caching for Claude 3.7 Sonnet.

The first was the cache-aware rate limit. On the Anthropic API, prompt cache read tokens ceased to count toward Claude 3.7 Sonnet's Input Tokens Per Minute (ITPM) limit, which gave developers more throughput from the limit they already had. The Output Tokens Per Minute (OTPM) limit stayed where it was. Anthropic said this made Claude 3.7 Sonnet particularly powerful for applications that need extensive context together with high throughput. It named three kinds: document analysis platforms that keep large knowledge bases in context, coding assistants that reference extensive codebases, and customer support systems that use detailed product documentation.

The second was simpler cache management. When a developer sets a cache breakpoint, Claude 3.7 Sonnet automatically reads from the longest prefix that was cached earlier. Developers had previously needed to track cached segments by hand and specify which ones to use, and the update removed that work. At announcement, this behavior was available on the Anthropic API and on Google Cloud's Vertex AI.